`output_format` is a deprecated parameter for structured outputs, and its value now goes in `output_config.format`. When `output_format` is sent in the request body to Claude Opus 5.6, the API returns a 400 error unless the request also has the `structured-outputs-2025-11-13` beta header. Code that migrates from Claude Opus 4.5 or Claude Opus 4.1 should check for the old parameter and move its value.